**Diagnosis that starts on its own and stays quiet otherwise**

An on-call team may want an investigation already underway when a new alert shows up, without a Slack post after every uneventful check. Comparing the alerting dashboard with its last known state on a schedule, then investigating whatever differs, produces that result. In Claude Tag this is set up as a routine, created with a message to `@Claude` in a channel that has a Monitoring connection. Checks that find no change produce no post.